**In my prototype I just let Claude mirror whatever language the chat is in. Is that good enough to ship, or should I pin it down somewhere?**

Pin it down before you ship. Claude does work out its response language from the conversation, but a production application should state the target language explicitly. Put that statement in the system prompt, the instruction text you pass alongside the conversation messages (the `system` parameter in the Messages API). It's the most reliable location because the instruction stays stable across every turn of the conversation. One sentence is enough, such as "Always respond in Spanish, regardless of the language the user writes in." The advice applies to every Claude model.